At a surveying company, managers often correct the job code on a Cowork cloud session days after the work ends. The invoicing integration keeps showing the old code, because it refreshes only sessions whose timestamp moved.

Polling the Compliance API's remote session list by `updated_at` can miss a tag change. For Claude Enterprise organizations eligible for tags, the signal to follow is the `ccr_session_tags_updated` activity in the Activity Feed. It has three limits:

- It gives the IDs of the changed tag keys, never a key's text or a value.
- It isn't recorded when a session moves into or out of a project.
- When a chat continues in a session, a tag change on that session records `claude_chat_tags_updated` instead.

The integration should watch both activity names, then read current tags from `session.tags` on `GET /v1/compliance/apps/sessions/remote/{session_id}/messages`.